Pinging a server proves only that it is switched on. A grant-writing service learned this when its hosts answered every ping for hours while the program that fetches agent jobs had crashed. The PHP developer wants a check on the fetching itself.

For a self-hosted environment in Claude Managed Agents (beta, header `managed-agents-2026-04-01`), the field for liveness alerts is `workers_polling`. It counts the workers, the processes that claim queued work, that have polled in the last 30 seconds. A crashed worker stops polling and drops out of the count.

The value comes from `GET /v1/environments/{environment_id}/work/stats`. In PHP the call is `$client->beta->environments->work->stats()` and the field is `workersPolling`, as in Java; C# and Go call it `WorkersPolling`. The check belongs in monitoring tooling outside the worker host and authenticates with the organization API key.